A trader's own balances, positions, open and historical orders, account summaries and trades on the Gemini digital-asset exchange can be made readable to Claude for account-level insight. Limits apply to this: access is read-only, and the marketplace listing on claude.com says that the server does not move funds and never stores the user's credentials. The plugin offering this access is Gemini MCP.